**`organization_type_not_supported` and `parent_organization_required`**

`organization_type_not_supported` and `parent_organization_required` are two error codes that the Claude API's beta Get RBAC Role endpoint can return, each with HTTP status 400. Either one arrives as the value of `error.details.error_code` in the response body. The endpoint, `GET /v1/organizations/rbac_roles/{rbac_role_id}`, retrieves an RBAC (role-based access control) Role by ID and belongs to the RBAC Roles API, which is available to Claude Enterprise organizations only.